**Our activity feed prints "delegated to a subagent" whenever Claude Managed Agents sends `session.thread_created`. A user says no delegation took place in their run. Could the webhook be wrong?**

More likely the label is too narrow. In a multiagent session, `session.thread_created` has two triggers. One is the coordinator opening a new subagent thread, which is the case your feed assumes. The other is the session's advisor being consulted. Both arrive under the same `data.type`, and webhook payloads carry only the event type and resource IDs.

Use neutral wording such as "new thread opened" when the webhook arrives, or fetch current state from the API before you describe the event as a delegation.